**Checking Claude's locked and flexible tags**

The locked and flexible tags in Claude's syllabus graph represent Claude's own reading of the dependencies, derived from standard textbook orderings and prerequisite logic. They deserve a check before any reordering. A week tagged flexible may carry a hidden dependency specific to the course, such as a concept the teacher builds on in discussion or a problem set that assumes the material. Where the teacher would tag a week differently, course-specific knowledge beats the generic read.